A developer at a bike-share operator runs one web process on one port. It serves the fleet MCP server, a health check, a metrics page, and the OAuth endpoints. She wants Claude to reach only the fleet tools and assumes the monitoring pages stay hidden.

In an MCP tunnel in Claude Enterprise, a route (the path from the proxy to an MCP server) exposes every path on its internal host and port. Her health check and metrics page are exposed along with the tools, so each path should require authentication.

Endpoints that must work without authentication are placed by kind:

- An OAuth metadata, token, or registration endpoint may remain open on the route's port.
- Anything else, such as health, metrics, or an MCP server with no sign-in, goes on a port that has no route.

She moves health and metrics to a second, unrouted port and leaves the OAuth endpoints in place.